Two developments land on a sole in-house litigator's desk the same morning: a court sets a new filing date in one case, and opposing counsel sends a settlement offer in another. He wants to know what to have ready before logging each.

The `matter-update` skill in the litigation-legal plugin of anthropics/claude-for-legal tells Claude to prompt only for the log fields an event is likely to affect, and it gives these two kinds of event as examples. Procedural updates, such as a deadline being set, usually touch `stage` and `next_deadline` only. A settlement offer might touch `materiality`, `exposure_range` and `status`. For the filing date he should expect questions about the substage and the upcoming deadline. For the offer he should be prepared to consider materiality, the exposure range and the matter's status.